A sales manager reviewing her team's accounts notices four situations: a call recorded last week, a customer nobody has met since spring, a deal in progress, and an internal supporter who has just taken a new job. She needs a next step for each.

The Common Room plugin's "Common Room Signal Types — Interpretation Guide," part of its account-research skill, calls these relationship signals. A recent meeting logged shows an active relationship with context available. No meeting in 90+ days means the relationship is cooling and warrants a check-in. An open opportunity in the CRM is an active deal, to be coordinated with the AE (account executive). A champion job change is a relationship risk or opportunity, so it can cut either way. If the gap since spring has reached 90 days, that customer is due a check-in.